**`mcp-client-2025-11-20` and its two alternatives**

`mcp-client-2025-11-20` is one of three beta headers that satisfy the Messages API requirement for MCP tunnels on Claude Platform, a research preview feature for calling private Model Context Protocol servers. The others are `mcp-client-2026-09-15` and `mcp-client-2026-11-21`, and a request needs one of the three. The Python SDK takes the value in `betas`:

```python
client = anthropic.Anthropic()

response = client.beta.messages.create(
    model="claude-opus-5-6",
    max_tokens=1000,
    messages=[{"role": "user", "content": "Use the hello tool to greet tunnel."}],
    mcp_servers=[
        {
            "type": "url",
            "url": "https://echo.YOUR_TUNNEL_DOMAIN_HERE/mcp",
            "name": "echo",
        }
    ],
    tools=[{"type": "mcp_toolset", "mcp_server_name": "echo"}],
    betas=["mcp-client-2025-11-20"],
)
```